Lukas, a DevOps engineer, runs Claude Code on Amazon Bedrock from a European AWS region. His team has set up the global cross-region inference profile, and he wants Claude Code to try that one first without changing his AWS region.

By default, Claude Code derives the cross-region inference profile prefix from the AWS region. The variable `ANTHROPIC_BEDROCK_REGION_PREFIX` names a prefix for Claude Code to try first instead of the derived one. The accepted values are `us`, `eu`, `apac`, `jp`, `au`, and `global`.

```bash
export ANTHROPIC_BEDROCK_REGION_PREFIX="global"
claude
```

Two conditions limit it. The variable requires Claude Code v2.1.224 or later, so Lukas confirms that his teammates have updated. It is also ignored in AWS GovCloud regions, which means that a colleague working in GovCloud sees no effect from setting it.